**Approval gates in the ad-manager skill**

Anthropic's small-business plugin, kept in the GitHub repository anthropics/knowledge-work-plugins, includes a skill called ad-manager. One of its reference files, `change_playbook.md` (the Change Playbook), lists the ad account changes worth making and the approval gate that each one needs. The playbook starts from one premise: every change it covers spends, stops or redirects the owner's money. Recommending a change is therefore free, while making one requires a fresh yes.

The gate is an approval block, a short summary with the same shape every time and the dollars first. The owner should be able to decide without scrolling.

```
Change:      <what, named exactly as it appears in the ad account>
Costs today: <$ per month at current settings>
After:       <$ per month after the change>
Net:         <$ change per month, plus the expected effect on results>
Reversible:  <Yes or No, and how>
Proceed?
```

Each block covers a single change, under the rule "One change, one block, one yes." Claude is told never to bundle, because an owner who approves "the plan" has not approved five separate spends. Approval also has a short life: if the conversation moves to another subject and later returns, Claude is to ask again.

Savings come with their cost attached. The playbook's illustration is a pause that saves USD 1,400 and also stops roughly 12 leads a month. Claude is told to state that expected loss next to the saving, since an owner who hears only the saving will be angry in three weeks.